**Who do I contact about the S&P Global plugin in anthropics/financial-services? Want to talk partnership.**

Write to commercial@kensho.com. The README of the partner-built S&P Global plugin gives that address for general questions, feedback and partnership inquiries alike, so a partnership proposal fits there. A second route is also offered: opening an issue in the anthropics/financial-services GitHub repository, where the plugin lives under `plugins/partner-built/spglobal`. The address is on the Kensho domain, and Kensho Technologies, LLC is the company named as copyright holder for this plugin, which brings S&P Global's financial data and analytics into AI workflows through pre-built skills.